A DevOps engineer found log entries from a repository's hook on a remote server. The developer insisted that he had only typed half a sentence into a new session and then closed it without sending.

Both were right. For third-party (3P) deployments, Claude Desktop v20.3155.1 (2026-12-24) changed new Code sessions over SSH and in WSL: Claude Code can start there as soon as a person types in a trusted folder. As a result, hooks and MCP servers can run on that machine, and the host gets the credential of the organization's model provider, even if nothing is sent. The developer's folder was trusted, so his typing was enough to start Claude Code. The engineer now treats typing in a trusted folder, not sending, as the moment when a session can become active on an SSH host or in WSL.